An administrator who has a plugin marketplace zipped on disk can test it against claude.ai synchronization from the command line, without connecting or storing it. The call needs a Claude Enterprise organization without HIPAA readiness enabled (Claude Platform, or Claude Console, organizations are not eligible) and an Admin API key scoped `read:plugins` or `write:plugins`:

```bash
curl https://api.anthropic.com/v1/organizations/plugin_marketplaces/validate_archive \
    -H 'Content-Type: multipart/form-data' \
    -H 'anthropic-version: 2026-10-21' \
    -H "Authorization: Bearer $ANTHROPIC_API_KEY" \
    -F 'archive=@/path/to/archive'
```

The scopes `read:org_audit` and `read:compliance_org_data` are not enough. This command invokes the Plugins API method named Validate Plugin Marketplace Archive.